"Another dimension" is the test that decides which limits apply when a Usage and Cost Analytics API report groups by project or project tag. Any `group_by` dimension counts as another dimension, `model` being one example, with four exceptions: `claude_project_id`, project tags, `cost_type` and `token_type`. A request with only those four kinds has no other dimension. The rule belongs to the beta under the header `analytics-usage-cost-2026-08-24`.